**`items.sources.enabled.slack_grid_channel`**

`items.sources.enabled.slack_grid_channel` is one of the settings levels that the `enabled` value can come from in the Anthropic Terraform provider's `anthropic_beta_claude_tag_slack_channels` data source. It holds a read-only `slack` block with Slack's own identifiers for the channel under another workspace. That block has two Strings: `channel_id`, starting with `C` or `G`, and `workspace_id`, starting with `T`.

```text
items.sources.enabled.slack_grid_channel.slack.channel_id     such as C0456EFGH
items.sources.enabled.slack_grid_channel.slack.workspace_id   such as T0123ABCD
```